**Admin API role sync reads empty fields after the version bump**

Our script reads `roles`, `group_id`, and `name` from the Claude Admin API's RBAC (role-based access control) endpoints. On `2026-10-21` those keys are missing. What are they called now?

**Answer:** These fields were renamed, and responses in API version `2026-10-21` leave out the old names. Update your script as follows:

| Resource | Affected responses | Old | New |
| --- | --- | --- | --- |
| RBAC groups | create, list, retrieve, update | `roles` | `role_ids` |
| RBAC group members | list, add, and removing a member | `group_id` | `rbac_group_id` |
| RBAC roles | list, retrieve | `name` | `display_name` |

So a group's roles come from `role_ids`, a membership's group from `rbac_group_id`, and a role's label from `display_name`.